Reaching for `curl` first reverses the recommended order when an agent reads live Claude Platform documentation. Fetching a docs URL, by `curl` or by a web fetch tool, is the fallback. It applies when the documentation tools are missing from the session or when one of their calls has failed.

```bash
curl https://platform.claude.com/docs/en/about-claude/models/overview.md
```

Such a request is worth attempting even if the agent suspects that it is blocked. The first choice, ahead of any fetch, is the Claude Platform docs MCP server.